An allow rule has to name its package if it is to keep approving a package-running command in Code's Auto mode. `Bash(pnpm dlx cowsay:*)` does that and still takes effect. The wildcard form `Bash(pnpm dlx *)` would permit any package, so it is disregarded and the command goes to the safety check. The same holds for any-package rules on `npm exec`, `yarn dlx`, `bun x` and `pnpx`. Auto mode took on this behavior in Claude Desktop v6.28899.2, released on 2026-11-19.